**On call, save blocked, message mentions a comment "no longer" shown for our organization. First move?**

Contact your Anthropic account team, and do it before anyone clears the attestation. The Security posture page message in claude.ai reads "This control's attestation has a comment that this page no longer shows for your organization," and the message itself asks you to make that contact before clearing.

The usual quick fixes don't apply here. A reload does not end this refusal. Passing the save to someone with a higher role is no fix either, because the refusal can apply to every member who can attest, an Owner included. Don't try the save again yourself, and don't ask another member to try it.